**Q: I run merchandise planning, and we moved off spreadsheets onto a centralized tool with historical reporting. Surely that earns top marks on Anthropic's retail AI readiness matrix?**

It earns the middle rating, not the top one. For merchandising and planning systems, the matrix in Anthropic's Enterprise AI Transformation Guide for Retail gives 3-4 points ("Growing capability") to centralized planning tools with historical analytics. Your former setup fits the 1-2 range ("Building foundation"), which covers spreadsheet-driven work and tribal knowledge. The 5-6 range ("Transformation ready") calls for AI-augmented demand forecasting and automated replenishment.